The deduplication pattern in the `sql-queries` skill, part of the data plugin in Anthropic's knowledge-work-plugins repository, keeps the most recent record per key. A CTE (common table expression) named `ranked` numbers the rows of each `entity_id` with `ROW_NUMBER()`, ordered by `updated_at` descending, and calls that number `rn`. The final query keeps only rows where `rn` is 1.

```sql
-- Keep the most recent record per key
WITH ranked AS (
    SELECT
        *,
        ROW_NUMBER() OVER (
            PARTITION BY entity_id
            ORDER BY updated_at DESC
        ) as rn
    FROM source_table
)
SELECT * FROM ranked WHERE rn = 1;
```